**Q: People at my new job keep saying "SDLC" when they talk about adopting Claude. What does it stand for, and is there a standard set of steps?**

SDLC stands for software development lifecycle, the process that carries a piece of software from an idea all the way to production. Most organizations run some version of the same six stages: planning, design, building, testing, deploying and maintaining software. Your company's process is likely a variant of that list. Claude Academy's AI-native SDLC playbook uses the same six, under the names Plan, Design, Build, Test, Deploy and Maintain, to compare how each stage works traditionally with how it works when Claude supports it.